**Back-of-envelope: what 1,000 solved coding tasks would cost on Claude**

Multiplying Anthropic's per-solved-task figures by 1,000 makes the differences between Claude models easier to see. The figures come from a SWE-bench Pro subset, priced as a customer is billed, with scores that are not comparable to the public leaderboard. Your own traffic will give different numbers.

On the 478-problem subset:

- Claude Sonnet 5.5 at `high` effort (default): 87.6% solved, $0.11 USD each, so $110.
- Claude Opus 5.5 at `low`: 87.4%, $0.12 USD each, so $120.
- Claude Opus 5.5 at `medium` (default): 92.8%, $0.22 USD each, so $220.
- Claude Fable 5.1 at `high` (default): 92.3% in a single run, $1.19 USD each, so $1,190.

The first two lines are close even though each Opus 5.5 token price, cache reads too, is double the Sonnet 5.5 price. Anthropic puts that gap at about 7% per solved task, with solve rates inside run-to-run noise. The step from the second line to the third adds $100 and 5.4 points of solve rate. The fourth line costs about five times the third for a score that matches it within noise, on a subset both models largely saturate.

To go higher, switch to the 463 problems whose reference solutions also pass with no network access:

- Opus 5.5 at its default: 93.1%, $0.22 USD each, so $220.
- Opus 5.5 at `high`: 95.5%, $0.30 USD each, so $300.
- Opus 5.5 at `xhigh`: 96.5%, $0.75 USD each, so $750.
- Claude Fable 5.2 at `high`: 96.3%, $1.39 USD each, so $1,390.

The last two lines are level on score, and the Opus 5.5 total is a little over half the Fable 5.2 total.